**Who ends up reviewing Safety Cases once we're on EFS, and is there a switch I need to flip myself?**

Your own team reviews them, because Anthropic Human Review is always off under Enterprise Frontier Safeguards (EFS, in beta). Whether you flip a switch depends on how you connect your Google Cloud Storage bucket to the workspace.

In the Claude Console, saving the workspace with the bucket selected turns Anthropic Human Review off, which can take up to 2 hours. Through the Admin API, attaching the bucket doesn't do that by itself, so the attach request has to disable it explicitly, as in these Python SDK settings:

```python
inference_data_privacy={
    "safeguards_storage": {
        "type": "external",
        "external_storage_id": "estrg_01SDCCSbTxrXDpWc1phhtcfK",
    },
    "human_review": {"type": "disabled"},
}
```